A junior estimator, Tobias, is reading a forwarded email thread for a quote request. The drawing gives one tolerance on a bore, and a message written three days later gives a looser one. He wonders whether to take the newer number, or to play safe with the tighter one.

The customer-inquiry-intake skill in the Claude for Manufacturing plugin rules out both shortcuts. Its instruction to Claude reads: "Never silently resolve an ambiguity — not to the later value, not to the stricter one." A requirement stated two different ways needs a decision, so the skill records it in its ambiguous register, the list of conflicting requirements. The entry says why the conflict matters and shows every value found with its source. Tobias would see both tolerances listed, one traced to the drawing and one to the message.